# The Four Rules of Minimal Change in Claude Coding Prompts

Overengineering is the habit of building more than a task calls for. Claude Opus 4.5 and Claude Opus 4.6 lean toward it in three recognizable ways: extra files, unnecessary abstractions, and flexibility that nobody requested. When that behavior appears, the remedy is specific prompt guidance that keeps solutions minimal.

Anthropic's sample prompt for this purpose begins with a general rule:

```text
Avoid over-engineering. Only make changes that are directly requested or clearly
necessary. Keep solutions simple and focused:
```

Four narrower rules follow, covering scope, documentation, defensive coding, and abstractions.

**Scope** limits what gets touched. Claude is told not to add features, refactor code, or make "improvements" that go past the request. The code around a bug fix does not need tidying, and a simple feature does not need added configurability.

**Documentation** limits annotation. Code that Claude didn't change gets no new docstrings, comments, or type annotations. Comments belong only where the logic isn't self-evident.

**Defensive coding** limits guards. Scenarios that can't happen get no error handling, fallbacks, or validation. Claude is asked to trust internal code and framework guarantees. Validation is kept for system boundaries, meaning user input and external APIs.

**Abstractions** limits structure. A one-time operation gets no helper, utility, or abstraction, and hypothetical future requirements do not drive the design. The prompt defines the target directly: "The right amount of complexity is the minimum needed for the current task."

Each rule carries its own allowance. A clearly necessary change is still permitted even if it wasn't requested, tricky logic can still be commented, and data arriving from a user or an external API is still validated.